The Anthropic webinar "Claude Code for Data Engineering" includes a topic on data pipeline failures, with Claude in two roles. Viewers learn how to analyze a pipeline failure with Claude as the investigator. They also learn how to orchestrate class-wide remediation through Claude, which means fixing the whole class of problem and not only the single instance that failed. The webinar is available on demand on claude.com.